**Check, point, remove, apply**

First comes a passed check that each pod of the running Helm stack reaches Anthropic through the forward proxy. Next, an operator of the Claude Enterprise MCP tunnel points `networkPolicy.egress.anthropic` at that proxy. The proxy's temporary entry then leaves `networkPolicy.egress.mcpServers`, while the other entries stay. Last, the change is applied to the running tunnel stack, and the pods no longer have a direct route to Anthropic. The three actions after the check make up finishing the egress policy, which is needed when the forward proxy was added under `mcpServers`.